Before merging a rate limiter built with Claude Code, Devon wants to know three things: whether the plan was fully carried out, whether the tricky cases are tested, and whether anything unrelated got touched. Past code reviews buried him in naming quibbles.

Claude Code's built-in adversarial review fits. Claude spins up a fresh subagent, one that did not help build the code, to review it from a new perspective. Claude Academy gives this example prompt:

```text
Use a subagent to review the rate limiter diff against PLAN.md. Check that every requirement is implemented, the listed edge cases have tests, and nothing outside the task's scope changed. Report gaps, not style preferences.
```

The prompt gives the reviewer a yardstick, the plan file `PLAN.md`, and lists three concrete checks that match Devon's questions. Its last sentence keeps the report on missing work. For another feature, he swaps in that diff and plan file.